Thinking about what's next, talking to customers and prototyping are the three activities that replaced implementation time for the person who created Claude Code. The amount of prototyping was much greater than he had expected, and it covered both external products and internal automations. He explained that the change happened because Claude Code now handles implementation in the background. This was Boris Cherny of Anthropic, speaking about himself in his Office Hours conversation with Niklas Gustavsson of Spotify.